A reference librarian evaluating web-reading add-ons for Claude wants to know what stands behind each one: whose collection of pages is it, and how large? For Lyrenth, a plugin in the Claude marketplace that converts public URLs into clean Markdown, the company gives its own figures. Lyrenth says the plugin is backed by a web index that it built independently. It puts the size at over 1.9 billion pages and says the index is growing by about 50 million pages a day. Both numbers come from Lyrenth's listing, so the librarian should record them as the vendor's claims, keeping the "over" on the total and the "about" on the daily growth, since neither is an exact count.